**Write permissions for `review-responses/`**

`review-responses/` is the prefix where your team writes its Safety Case responses in a customer-owned Amazon S3 bucket for Enterprise Frontier Safeguards (EFS, in beta). Beyond read access, users who write there need `s3:PutObject` on `review-responses/*` and `kms:GenerateDataKey` on the bucket's key, added to their own IAM policies. Write responses with the bucket's default encryption, because Anthropic can't read a response under another KMS key.